Synthesia, a software startup, appears in Anthropic's Intercom case study as an example of what Fin, Intercom's Claude-powered AI agent, did for a startup customer. Within six months of implementation, Fin resolved over 6,000 conversations for Synthesia and saved over 1,300 hours. Self-serve support rates over that period reached as high as 87%, according to the case study.